### Why earlier MCP tools stay in place after an update error

Claude Code does not drop what it knows about a Model Context Protocol (MCP) server just because an attempt to update that knowledge goes wrong. The server's earlier tools, prompts, and resources remain as they were, and only a subsequent successful refresh replaces them. This fallback applies to the refresh request that Claude Code makes after a connected server announces a change with a `list_changed` notification.